**Weak and sound reasons to hand-write the agentic loop on the Claude API**

An agentic loop calls the API, runs the tools that Claude requests, returns the results and repeats. The tool runner, a beta helper in the Python, TypeScript, Java, Go, Ruby, PHP and C# SDKs, does this automatically. A manual loop is the same cycle in your own code.

Two common reasons for rejecting the runner are mistaken. The first is that it forces a schema library on the project. Neither Zod nor Pydantic is needed: TypeScript's `betaTool()` and Python's `@beta_tool` take raw JSON Schema, and the remaining SDKs work with plain structs, maps or classes. The second is that the end of the conversation is hard to spot. The runner simplifies this, since iteration finishes once Claude stops calling tools and the last message yielded is the final response. Most SDKs add a one-shot form, such as `runner.until_done()`, `runner.runUntilDone()` or `RunToCompletion()`. Catching tool errors and changing a result before Claude sees it are also within the runner's reach.

The sound reasons fall into two groups. A manual loop is recommended for human-in-the-loop approval, custom logging and conditional execution. It is also appropriate when you want ownership of the whole loop, for example when:

- you need control that the runner doesn't expose, such as a custom transport, a request shape that the SDK cannot build, or per-token streaming in an SDK whose runner lacks it;
- you prefer not to depend on a beta feature;
- your control flow doesn't match the runner's per-turn hooks, as when unrelated work is interleaved mid-loop.

Async tools, where a slow call is answered at once with `status: "running"`, need a manual loop too, because the runner doesn't support them.